**`EnterWorktree` in Claude Code 2.1.157**

`EnterWorktree` gained the ability to switch between Claude-managed worktrees in the middle of a session in Claude Code 2.1.157. That release also changed what happens to those git worktrees once the work ends: they were now left unlocked when the agent finishes, so that either of these git commands can clean them up:

```bash
git worktree remove
git worktree prune
```